Lucía maintains a captioning display for an English conversation club that meets on Zoom. Members sometimes slip into other languages, and she wants the live text to stay in English and not change on its own. The manual WebSocket example in the RTMS skill of the Zoom plugin (anthropics/knowledge-work-plugins) gives three transcript parameters for Zoom RTMS.

`content_type` 5 means TEXT. `src_language` sets the source language, and 9 is English. `enable_lid` governs switching: setting `enable_lid: false` fixes the language, with no auto-switch. Lucía places the block under `transcript` inside `media_params` when her client sends the media handshake, DATA_HAND_SHAKE_REQ (`msg_type` 3), on the media WebSocket:

```javascript
transcript: {
  content_type: 5,            // TEXT
  src_language: 9,            // English
  enable_lid: false           // Fixed language, no auto-switch
}
```